**Claude Haiku 4.5 as a fallback for Claude Haiku 5.5**

Claude Haiku 4.5, used as a fallback for a conversation that began on Claude Haiku 5.5, doesn't get the newer model's reasoning. Thinking blocks are the content blocks that carry that reasoning, and Claude Haiku 4.5 can't read the ones Claude Haiku 5.5 produces. The Messages API drops them from requests to Claude Haiku 4.5 and raises no error. The fallback code should still send the conversation's whole history.